**Q: I use Claude Code every day and I'd hate for throwaway Agent SDK test chats to get mixed in with my real history. How do I keep them apart?**

Give the demo runs their own directory and pass it as `cwd`. The Claude Agent SDK files transcripts by project directory, so a dedicated `cwd` keeps demo sessions isolated from your real Claude Code sessions. In Python:

```python
import os
from pathlib import Path
from claude_agent_sdk import ClaudeAgentOptions

DEMO_DIR = str(Path("session_browser_demo").resolve())
os.makedirs(DEMO_DIR, exist_ok=True)

opts = ClaudeAgentOptions(cwd=DEMO_DIR)
```

Be aware that a relative path like this one resolves against the current working directory, which in a notebook is the kernel's working directory.